On Claude Models on Google Cloud (Anthropic managed), a scheduled deployment does not depend on its creator keeping Google Cloud access. This Claude Managed Agents (beta) resource, which starts agent sessions on a cron schedule, goes on running after that access is revoked. Stopping it requires a pause or an archive, shown here in Python:

```python
client.beta.deployments.pause(deployment.id)
# or, permanently:
client.beta.deployments.archive(deployment.id)
```